**Continuing with fewer features when `gh` is missing**

When the GitHub CLI is not installed, a distributed Claude Code slash command can still run with reduced functionality and tell the user so. The check works on a `FEATURES` string that gains "github" if `command -v gh` succeeds and "docker" if `command -v docker` succeeds:

```bash
if echo "$FEATURES" | grep -q "github"; then
  # Full functionality with GitHub integration
  echo "✓ GitHub integration available"
else
  # Reduced functionality without GitHub
  echo "⚠ Limited functionality: GitHub CLI not installed"
  echo "  Install 'gh' for full features"
fi
```

In anthropics/claude-plugins-official, the command-development skill's `marketplace-considerations.md` files this pattern under the heading Graceful Degradation.